**File types Claude accepts for discovery uploads**

Claude can work with a variety of file types, so additional discovery files can be uploaded in their native formats. PDFs, Word files, Excel spreadsheets and emails are all examples. Direct upload complements the Gmail and Google Drive integrations: those let Claude search materials stored in the connected tools, while uploading covers any further files the lawyer has for the case.